After registering her agency's bucket with Anthropic, Ingrid sees HTTP 200 and wants to record the result in an inventory table. She also wonders whether the bucket is now verified.

It isn't yet. A successful call to the Claude API's beta Create External Storage endpoint (`POST /v1/organizations/external_storage`, with `anthropic-beta: efs-2026-10-01`) saves the storage as `pending_configuration`, and verification happens at activation. The response has this shape:

```json
{
  "id": "estrg_01SDCCSbTxrXDpWc1phhtcfK",
  "created_at": "2024-10-30T23:58:27.427722Z",
  "display_name": "display_name",
  "provider_config": {
    "account_id": "111122223333",
    "bucket_name": "acme-safety-retention",
    "region": "us-east-1",
    "type": "aws"
  },
  "setup_template_version": "2",
  "status": {
    "type": "pending_configuration"
  },
  "type": "external_storage",
  "updated_at": "2024-10-30T23:58:27.427722Z",
  "user_profile_id": "uprof_01SDCCSbTxrXDpWc1phhtcfK"
}
```

Her table should allow nulls for `display_name`, `user_profile_id` and `setup_template_version`; the last is null when no version was recorded, as for storage not yet activated or not on S3. The `id` starts with `estrg_`, except that `aws` storage through Claude Platform on AWS uses its bucket ARN.